Before tightening a limit for the whole tenant, Victor wants to know which of his fourteen organizations will notice. He has been opening each organization's settings in turn and copying the values into a spreadsheet.

**Preview impact** in Claude for Government answers the question directly. On the tenant Config page, Victor changes the setting and selects **Preview impact** before he saves. It shows what each organization has now and what it would get. With a restriction such as the session idle timeout, where the tightest value takes effect, he can see which organizations' values would change.

Preview isn't available for settings whose values are hidden for security reasons, for example settings that can contain authorization tokens. Order matters as well: make the change, preview it, and only then save.